**The eager input streaming field in Go, Java, Ruby, C# and PHP**

The Claude API tool setting `eager_input_streaming` turns off buffering of a user-defined tool's input on streamed requests. The Go, Java, Ruby, C# and PHP Claude SDKs expose it as a field on the tool param type. Across these SDKs it appears in the following spellings:

```
EagerInputStreaming
.eagerInputStreaming(true)
'eagerInputStreaming' => true
eager_input_streaming:
```

Ruby has one more form. A tool written as a `BaseTool` subclass for the Tool Runner (beta) enables it with:

```ruby
tool_options eager_input_streaming: true
```